To cut trace volume, Hana sends her Managed Agents session requests with the sampled flag off, the OpenTelemetry setting that says whether a trace is recorded. A few agent spans still reach her collector. In another session, a message sent mid-task produces no span at all.

Both results follow the Claude API's sampling rules for `anthropic.session.turn` spans, where a turn is the agent's work on a session thread for one trigger. A turn's spans follow the sampled flag of the request that led to the turn.

The stray spans come from an exception: the API still emits a turn that starts when a workflow run ends, even when the session's requests had the flag off. The missing span comes from a second rule. When a new message ends a turn that the API didn't emit, the API doesn't emit the next turn either.